**Customer-managed encryption keys (CMEK) and Claude Science compute**

CMEK organizations can still use their own machines for Claude Science. An Owner can let members run code on their own computers and on machines reached over SSH. The exception is a key that covers only some workspaces, in which case these options aren't available. Where messages come from also matters: code runs on these machines only when a member sends messages from the Claude desktop app on their computer. Messages sent from the web or a phone don't run code there.